**Where the Server Card schema and threat model are maintained**

An implementer of MCP Server Cards, the discovery documents for remote Model Context Protocol (MCP) servers, will not find the normative CORS, caching, and transport requirements or the full threat model inside SEP-2127 (created 2026-01-21, now Final and historical). They are kept in discovery documentation that sits beside the TypeScript schema acting as the single source of truth, the generated JSON Schema, and valid/invalid example documents. The repository named for all of this is `modelcontextprotocol/experimental-ext-server-card`, which the proposal describes as graduating to `ext-server-card` on acceptance.